Writing a runbook for his fishing-forecast service, an engineer wants one template for every step that fixes worker credentials after a database restore of self-hosted Claude Managed Agents. He keeps looking up the flags separately for each command.

The `cma-server-admin` commands for environment keys, the keys that workers authenticate with, all follow the same shape. Run them from the top directory of the old archive, meaning the release being restored. Pipe in the API key with `echo "$ANTHROPIC_API_KEY" |` and pass `-key-file -`. Address the server with `-base-url http://127.0.0.1:8400`, and give the environment's `env_...` ID with `-env`.

```bash
echo "$ANTHROPIC_API_KEY" | ./cma-server-admin list-keys \
  -base-url http://127.0.0.1:8400 -env env_01595EKxaaTTGwwY3kyXdtbs \
  -key-file - -all
```

Only the subcommand and its extras change: `list-keys` takes `-all`, `revoke-key` takes `-key-id`, and `mint-key` needs nothing more.